The Model Context Protocol (MCP) does not assume what a participant supports. Each participant declares its support, and the protocol adapts to those declarations. This mechanism is called capability negotiation, and it is the practical form of "interoperability over optimization," the MCP design principle that prefers gracefully degrading features to ones requiring every participant to be equally capable.